**How to turn on file checks for Inference hooks on Claude Enterprise**

File checks are the part of Inference hooks that lets an organization's endpoint allow or deny a file uploaded in claude.ai before Claude stores it. The feature is in beta on Claude Enterprise and starts out disabled, so someone has to enable it on purpose.

**Before starting**

- The organization needs to be on Claude Enterprise, the account type on which the beta is offered.
- The person making the change needs to be an Owner, which is the role that Anthropic names for this step.

**Steps**

1. Open Organization settings.
2. Go to Data and privacy.
3. Select Inference hooks.
4. Turn on **Check files**.

Written as a single path, the location is Organization settings > Data and privacy > Inference hooks, and the name of the setting is "Check files".

**What the endpoint can base its decision on**

Once the setting is on, the organization's endpoint has three kinds of information that it can use to decide on a covered upload:

- the file's details,
- the file's Microsoft sensitivity label, or
- the file's content.

The endpoint's decision is either to allow the file or to deny it, and that decision comes ahead of storage. Because file checks are off by default, none of this takes effect until an Owner has completed step 4. Anthropic points readers to its docs for more details on the feature.